**First-time admin here. What's the quickest route from nothing to a working Workload Identity Federation setup, and can we script it later?**

Start in the Claude Console. Open the Workload identity page at `platform.claude.com/keys/workload-identity` and select **Connect workload**. This guided wizard creates all three resources that federation needs: the issuer (your registered identity provider), the service account (the identity your workload acts as), and the federation rule that binds them. It then verifies the connection end to end.

Scripting is available through the Admin API, which manages the same resources programmatically. It has separate API reference pages for service accounts, federation issuers, and federation rules, with parameter details and response schemas.